**If I paste a batch of tracking numbers into the Order Management for Etsy plugin, does it just apply them all without asking me?**

It doesn't. The skill that handles this in the Order Management for Etsy plugin for Claude is `add-tracking`, and it adds tracking numbers to Etsy orders or marks them as shipped only after the seller checks each match. Pasting tracking numbers is one of the situations it is meant for. The others are having a carrier export and asking to complete or close orders. The plugin's marketplace listing states the rule in one sentence: "You approve every tracking number before it is sent."